An administrator has two errands: a colleague cannot find the calendar of scheduled routines, and the team wants to limit which domains a cloud environment can reach. The Claude Code 2.1.271 release changed both areas of Claude Code on the web.

The Routines page on claude.ai/code got a new layout with Yours and Templates tabs and two-column routine cards that show run status. Its calendar view was removed, which explains the colleague's search. For the second errand, the Cloud environments editor in admin settings gained a Custom network access option. It offers the same allowed-domains list as the environment dialog on claude.ai/code, so she can edit that list from admin settings.